**Data availability challenges in Claude financial analysis**

A data availability challenge arises when a user asks Claude for financial data that doesn't exist or isn't available through the current integrations. Such a request can derail the analysis. The solution is to start by asking what is available for the company in question, for example: "What operational metrics does Daloopa have for Spotify?" Daloopa is the integration focused on SEC filings and fundamentals. This preliminary check prevents building an analysis around data that cannot be retrieved.